Unless a setting prevents it, Claude Code registers its `claude-cli://` handler with the operating system, since the key that blocks registration starts out unset. Blocking it requires the string `"disable"` in a user, project, local or managed settings file. The key that receives this string is `disableDeepLinkRegistration`, so the complete entry reads `{"disableDeepLinkRegistration": "disable"}`.